Two services at a credit union read organization settings from Claude's Compliance API with different keys. One works, and the other fails on every call with a 403 `permission_error`:

```text
Missing required scopes. Got: ['read:compliance_org_settings'] Needed one of: ['read:compliance_org_data', 'read:org_audit']
```

The `Got:` list shows that the failing Compliance Access Key carries only `read:compliance_org_settings`, a retired scope that authorizes nothing. Retrying `GET /v1/compliance/organizations/{organization_id}/settings` returns the same error each time. A key's scopes are immutable after creation, so the key can't be edited either. The repair has three steps, in order:

1. Create a new Compliance Access Key with `read:compliance_org_data` selected.
2. Update the failing service to use it.
3. Delete the old key.

The working service's key already carries `read:compliance_org_data`, so the retirement doesn't affect it and it needs no change.